A graduate student in marine biology is skimming a stack of journal articles full of tables, plots and figures. She is curious how quickly the model behind a free AI search tool could get through one of those papers.

Anthropic's customer story about Perplexity gives a figure for Claude 3 Haiku, the model Perplexity used in the free tier of its conversational answer engine. The story says Claude 3 Haiku can read a data-dense research paper, charts and graphs included, in less than 3 seconds. Among its headline results, the story lists the same point as "<3 seconds for Claude 3 Haiku to read dense research." The number is Anthropic's claim, and it refers specifically to Claude 3 Haiku.